**Avoiding clarification rounds with Claude**

Vague requests can cost extra messages, because Claude may need clarification before it can help and the person then has to write again. An incomplete prompt has a similar cost, since the missing piece arrives as a follow-up. To spend less of a Claude plan's allowance this way, put detailed instructions and the context that matters into each message, then reread and edit it before pressing send. These steps are the usage limit practices of writing specifically and reviewing each prompt.